**I found SEP-2575 about making MCP stateless. Can I implement my server straight from that document?**

Use it for background, but not as your requirements list. SEP-2575, titled "Make MCP Stateless", is a Standards Track proposal for the Model Context Protocol (MCP), created on 2025-06-18. It has reached Final status and is kept as a historical record of the design as it was accepted. Anything that changed in the protocol after finalization does not appear in it. For authoritative requirements, read the current MCP specification together with its changelog. SEP-2575 is the place to learn why the initialization handshake was targeted for removal, while the specification determines what your server has to do.